Omitting `thinking`, `redacted_thinking`, client-side `tool_use` and unpaired `server_tool_use` blocks from a replayed turn can look like a harmful edit, but in one situation the Claude API's rules for continuing a conversation ask for it, and it is compatible with the preserved-thinking check. It applies from the very first replay of that turn. The situation is a turn containing a `fallback` block: the omitted blocks are those ahead of the final `fallback` block, which keeps its original position.